Skills installed from Claude's directory are view-only. A user can put such a skill to work but can't edit its contents. When the user wants the skill to behave differently, the route is to download a copy, modify that copy, and upload it as a skill of their own.